On his first on-call shift at a food delivery startup, a junior developer gets paged because checkout is slow. He asks a colleague what engineers normally do at this point.

Anthropic's October 6, 2025 article "Optimize code performance quickly" describes the usual routine. According to it, performance optimization typically begins when users complain or monitoring alerts fire, which is exactly what happened to him. Developers then open profiling tools, which show where an application spends its time; the article names Chrome DevTools, New Relic and Datadog. With these they examine flame graphs (charts of time spent per function call), identify CPU hotspots (code that uses the most processor time), and correlate the slow functions with business logic. The article calls this pattern reactive, because the work starts only after the slowdown has already appeared.